**Seeing what a command actually printed**

Lena is a student on her first web project. Claude Code ran her test suite, but the screen shows only the command and a count of output lines. To read the failures, she has been rerunning the tests herself in a second window.

The details are one keystroke away. By default, the Claude Code transcript collapses each tool call, meaning an action such as running a shell command, into a short summary like the command Claude ran and how many lines it produced. Pressing `Ctrl+O` switches the whole transcript to the expanded view, so Lena can read the test output there.

The shortcut suits an occasional look. If she wanted the full input and output of every tool call shown inline as it happens, she would set the `verbose` key to `true` in a settings file.